**Progress updates on the Claude API: what they are and which models write them**

An agent that calls tools over many steps often writes a short note before a call, such as what it just found and what it will check next. On the Claude API these notes are called progress updates. Nine models deliver them as `thinking` blocks: `claude-fable-5-2`, `claude-mythos-5-2`, `claude-fable-5-1`, `claude-mythos-5-1`, `claude-fable-5`, `claude-opus-5-6`, `claude-opus-5-5`, `claude-sonnet-5-6` and `claude-sonnet-5-5`. Any other model puts the same kind of note in a `text` block.

Three of the nine sort their notes by length. Claude Opus 5.6, Claude Sonnet 5.6 and Claude Sonnet 5.5 keep brief remarks as `text` and turn notes longer than a sentence or two into progress updates, so an interface built on them can receive commentary in both block types.

Whether the update's words reach the application depends on the thinking `display` setting. Its default on these models is `"omitted"`, and under that value the update blocks arrive empty.

The feature is in beta, under the header `thinking-display-updates-2026-08-18`. It is offered on the Claude API, Amazon Bedrock, Claude Platform on AWS, Microsoft Foundry, and Claude Models on Google Cloud in both the Anthropic managed and Google managed forms. Requests through Amazon Bedrock's bedrock-runtime carry the beta in the request body, inside the `anthropic_beta` array. Progress updates are eligible for zero data retention (ZDR), though restrictions apply to Covered Models.